An injury victim represented by a small law firm should not end up with a weaker case than one represented by a large firm. That principle is the founding idea of EvenUp, a North American legal startup. The AI platform that EvenUp built on it supports personal injury practices at every stage of a case, whether the customer is one lawyer working alone or a firm operating in several states.